**Q: Who checks the gap inventory entries, and on which model?**

Two skeptic reviewers check them. In the gap inventory step of Anthropic's Claude Code Migration Kit, these reviewers attack the proposed entries, batched by file or struct. They work in parallel and in separate contexts, neither sees the other's verdict, and each must cite the line that justifies its call. They run on the model filled into the prompt's `[reviewer model]` placeholder, which comes from the Model plan signed off at the feasibility gate. Letting the reviewers inherit the session's default model counts as a deviation, and the prompt requires Claude to log it.